**Q: What can an admin lock down in Claude Code when it comes to who gets in and how much they spend?**

Access to Claude Code can be controlled with SSO (single sign-on). The Enterprise plan adds four access controls on top of that: role-based permissions, SCIM provisioning, tenant restrictions for personal accounts, and IP allowlisting. Spend and model controls are also Enterprise features. On that plan, admins can set spend limits for the whole organization, for groups or for individuals. They can choose which models people are able to use, and they can cap effort levels by role.